**The deploy step that never finishes**

Raj, a platform engineer, packaged his deployment script into a skill. At his own keyboard it works fine: it asks a question, he types an answer. When the agent runs it, the step sits forever:

```
$ python scripts/deploy.py
Target environment: _
```

For scripts bundled in Agent Skills, avoiding interactive prompts is a hard requirement of the agent execution environment. Agents operate in non-interactive shells. They cannot answer TTY (terminal) prompts, password dialogs or confirmation menus, so any script that blocks on interactive input hangs indefinitely.

Raj has to remove every point where the script pauses for a human, including "are you sure?" menus and password questions. The values should arrive through command-line flags, environment variables or stdin, for example `python scripts/deploy.py --env staging --tag v1.2.3`.